**Deploying a tunnel with no identity federation**

A team that skips Workload Identity Federation can still deploy MCP tunnels on Claude Platform (research preview) by a fully supported route. The team handles credentials itself: retrieving the tunnel token, creating and registering a CA certificate, and loading the token and server certificate as secrets into the tunnel stack, the software inside its network. Instructions sit under the **Without programmatic access** tab in both deploy guides, Helm and Docker Compose. This route is the manual option.